**The async job just finished. Safe to prune the pre-summary history?**

Q: An async tool call was running when threshold compaction fired. I kept the earlier messages, and the final result has now arrived. Can they go?

A: Not at this point. When an async call is running at a `compaction` block, you pass the block back as usual and retain every original message before it, including after the call ends. Those messages let the Claude API match the call's later `tool_result` blocks to the call, whether or not the block contains a summary. Remove them and the pairing fails, so the request returns the `unexpected tool_use_id` error.

Your chance to prune comes with a later `compaction` block that has a summary and had no call running at it. Threshold compaction is in beta under the `compact-2026-01-12` header.